**What an earnings preview takes from the call besides quotes**

Management's numeric guidance, the business drivers with data behind them, headwinds and risks, what analysts pushed on in Q&A, and themes for the coming quarter are all extracted from the last earnings call. Guidance entries are quantitative only, and a risk is quantified when a number is available:

```
- [metric]: [range or point estimate as stated by management]
- [risk 1 with quantification if available]
```

Claude records these items in `/tmp/earnings-preview/transcript-extracts.txt`, alongside the verbatim quotes, when it follows the `earnings-preview-single` skill from the S&P Global plugin in the anthropics/financial-services repository.